Two plants run the same factory maintenance-log application, one on Java 8 and the other on JDK 25. The lead developer wants Claude to summarize each week's machine faults, and has penciled in either a runtime upgrade or two separate versions of the integration code.

Neither is needed. The Anthropic Java SDK (`anthropic-java`), which connects Java applications to the Claude API, requires Java 8 or later, and its API calls are identical on every supported JDK. The following lines serve both plants unchanged:

```java
AnthropicClient client = AnthropicOkHttpClient.fromEnv();

MessageCreateParams params = MessageCreateParams.builder()
    .maxTokens(1024L)
    .addUserMessage("Summarize this week's conveyor faults")
    .model(Model.CLAUDE_OPUS_5_6)
    .build();

Message message = client.messages().create(params);
```

What differs is the code around the calls. Anthropic's examples use JDK 25's bare `void main()` and `IO.println()`; on earlier versions these become `public static void main(String[] args)` inside a class and `System.out.println(...)`.